**Q: Can't I just use `notifications/resources/updated` to tell my MCP client that a P1 incident was opened for a particular service?**

That notification can't express it. As SEP-3415 (created 2026-10-05), the proposal for the Model Context Protocol Events extension, explains, MCP's existing notifications are content-addressed and carry no parameters. `notifications/resources/updated` reports only that a URI changed, and the `list_changed` family reports only that a list changed. A statement like "a P1 incident was created for service X" needs subscription arguments, a payload schema and a payload, and these notifications have none of the three. The Events extension, for protocol revision `2026-07-28` and later, supplies them through event types that have an `inputSchema` and a `payloadSchema`.